**`disableBypassPermissionsMode` and `blockReadsOutsideWorkingDirectories`**

Both of these boolean keys were added to Claude Desktop's managed configuration in v1.46388.1 (2026-09-04). `disableBypassPermissionsMode` disables bypass permissions mode. `blockReadsOutsideWorkingDirectories` blocks reads outside working directories. The MDM names, deployed by plist or registry, are reused unchanged in JSON for a local file or bootstrap remote configuration, where they are nested under `workspace`:

```json
{
  "workspace": {
    "disableBypassPermissionsMode": "<boolean>",
    "blockReadsOutsideWorkingDirectories": "<boolean>"
  }
}
```